**Q: Our AI tool only touches employees and never customers, so the ai-governance-legal triage should go easier on it, shouldn't it?**

No. The use-case-triage skill in Anthropic's claude-for-legal repository lists "It's just internal" among its edge cases and holds that it doesn't change the analysis. Its reasoning is that internal AI use affecting employees, such as screening, monitoring or evaluation, is often higher-risk than customer-facing AI. If a user implies that internal scope reduces the risk, the skill tells Claude to flag the point. Expect that flag if you describe your tool as lower-risk because only staff are affected.